Mid-Ohio Food Collective, Ohio's largest food bank, ships new features from idea to production in 24 to 36 hours with Claude, according to Anthropic's case study. The same journey previously took two to three months. The figure applies to new features across FreshTrak, the Food Collective's software platform for pantries, soup kitchens, shelters and food banks, and it is one of the case study's two headline numbers.